An analyst doing diligence on a protein-design startup sees its designs compared against "clinical" proteins and asks how many of those actually succeeded. In the Binder Gauntlet back-tests (`binder-gauntlet/backtests.md` in anthropics/life-sciences), the group labelled "Marketed or clinical" mixes outcomes. Its statuses are public record from labels and company statements and were not re-verified.

Vobarilizumab, a bispecific single-domain protein, stopped after phase 2. Ozoralizumab, a trivalent single-domain protein, is marketed in Japan. Neoleukin-2/15, a de novo interleukin-2 mimetic, is the parent of a clinical candidate discontinued in phase 1. The taldefgrobep alfa entry is the adnectin domain only, residues 244–340 of the INN sequence (CHEMBL4297914), and it comes from an Fc fusion whose phase 3 missed its primary endpoint. Membership of that group therefore does not mean approval.